**Porting a request from `claude-opus-5-6` to a model that doesn't think by default**

A Messages API request that runs on `claude-opus-5-6` can depend on thinking without ever mentioning it, because that model starts with thinking on. Point the same request at a Claude 4.6 or later model whose default is off, and thinking has to be asked for explicitly. One extra request field does that: `thinking`, with its `type` set to `adaptive`.

```json
{
  "max_tokens": 1024,
  "thinking": {"type": "adaptive"},
  "messages": [{"role": "user", "content": "Hello, Claude"}]
}
```

The fragment omits `model`, which names the target model.